**Building a model dropdown for our agent config screen, grouped by family. What does Claude Managed Agents support for sessions?**

Sessions in Claude Managed Agents (beta) support twenty model IDs across five families:

- **Haiku:** `claude-haiku-5-5`, `claude-haiku-4-5-20251001`
- **Sonnet:** `claude-sonnet-5-6`, `claude-sonnet-5-5`, `claude-sonnet-5`, `claude-sonnet-4-6`
- **Opus:** `claude-opus-5-6`, `claude-opus-5-5`, `claude-opus-5`, `claude-opus-4-8`, `claude-opus-4-7`, `claude-opus-4-6`, `claude-opus-4-5-20251101`
- **Mythos:** `claude-mythos-5-2`, `claude-mythos-5-1`, `claude-mythos-5`, `claude-mythos-preview`
- **Fable:** `claude-fable-5-2`, `claude-fable-5-1`, `claude-fable-5`

Copy the strings exactly instead of generating them from a pattern. Two of them carry a date suffix (`claude-haiku-4-5-20251001` and `claude-opus-4-5-20251101`), one ends in `preview`, and the version numbers don't line up across families. Opus has the most entries with seven, while Haiku has two.